**Q: At what point should I stop troubleshooting OneLogin email problems with Claude myself and escalate? What should I send?**

For Enterprise plans and Console organizations using SCIM provisioning, four situations call for Anthropic Support:

- The SCIM and single sign-on attributes look identical, but people still can't reach their seats.
- You want confirmation of the email Claude recorded for specific people during SCIM provisioning.
- Ghost accounts (wrong-email seats) or rogue free organizations need cleaning up.
- An out-of-seats error appears although contracted seats are available.

Send your organization's domain, the email of the affected person and screenshots of the attribute mappings.